**The `input_json_delta` delta type**

`input_json_delta` is the delta type for `tool_use` content blocks, the blocks in which Claude calls a tool, in a Claude Messages API stream. Each delta has a `partial_json` field that holds a partial JSON string. A single fragment need not be complete JSON, as this one shows by stopping inside a value:

```json
{"type": "content_block_delta","index": 1,"delta": {"type": "input_json_delta","partial_json": "{\"location\": \"San Fra"}}
```